**Too many prompts on one task, too few on another**

Daniel, a real estate agent, wants Claude to check with him closely when handling client messages but to move faster on routine research. Claude Cowork offers three modes that control when Claude asks permission before an action such as using connectors:

- **Manually approve (Manual)**, formerly "Ask before acting": Claude pauses and asks for approval.
- **Automatically approve (Auto)**: Claude keeps working while an automated check reviews actions for safety, with exceptions for connector tools set to "Always allow." The check can miss risky actions.
- **Skip all approvals (Skip)**, formerly "Act without asking": Claude doesn't pause and nothing checks its actions automatically, apart from asking about tools set to "Always ask."

Daniel can switch at any time from the mode selector in the chat box. On Team and Enterprise plans, an admin controls whether Auto is available.